**Q: I'm new to this. The launch-your-agent skill said it gave my agent an "outbox" instead of real email. Where does that stuff go, and what does it look like?**

The outbox is the default way Anthropic's launch-your-agent skill mocks a connector on Claude Managed Agents. Rather than sending anything, the agent writes each would-be action as a JSON file to `/mnt/session/outputs/outbox/<seq>-<action>.json`. Each file uses the same payload shape the real call would take. With the skill's template email schema, the contents could look like this:

```json
{"to": ["sam@example.com"], "subject": "Weekly summary", "body_markdown": "Here is this week's summary."}
```

You can read the outbox folder like a queue of "what it would have done."